**Troubleshooting: Claude does not remember the previous conversation**

*Symptom.* An application uses the memory tool on the Claude API with a Claude 4 or later model. Claude saved notes in one conversation, yet the next conversation proceeds as though they did not exist.

*Expected behavior.* With the tool enabled, Claude looks at its memory directory automatically before it starts a task. It stores what it learns in files under `/memories` and reads them in later conversations to carry earlier work forward. Continuity depends on two conditions, and each can be checked.

*Check 1: the `tools` entry.* The later request has to include the same entry as the earlier one. In the Python SDK:

```python
message = client.messages.create(
    model="claude-opus-5-6",
    max_tokens=2048,
    messages=[{"role": "user", "content": "Help me respond to this customer service ticket."}],
    tools=[{"type": "memory_20250818", "name": "memory"}],
)
```

*Check 2: the store.* The handler, meaning your code that executes memory requests, has to serve the store it served before. `/memories` is only a prefix that the handler maps to actual storage such as database keys or a directory per user. If the second conversation is mapped to a different directory, Claude is shown different files.

*If both checks pass.* Inspect the replies your application sends. Each memory operation Claude requests is run by your application against storage you control, and the outcome goes back in a `tool_result` block. Confirm that its `tool_use_id` equals the `id` of the `tool_use` block that asked for the operation, and that its `content` reflects the files you expect.